The Merchkit plugin for Claude lets users manage the taxonomy and schema of their product catalog. They can inspect and edit four things: attribute definitions, acceptable values, AI generation instructions and attribute classes. Merchkit's Claude marketplace listing names a further capability, which is tracking and auditing changes to the product catalog across team members.